**Homeowners want a heads-up before their automations change**

"It just starts doing things," a customer writes about a smart-home app whose Claude Opus 5.6 coding agent edits lighting and thermostat scripts. The developer's stopgap is a fixed "Working…" banner that explains nothing.

In agentic coding, Claude Opus 5.6 can begin calling tools before it tells the user its plan. Adding this text to the system prompt asks for the plan first and for reports along the way:

```text
Before you start, tell the user in a sentence or two what you plan to do. While you work, give the user a short update alongside your next tool call whenever you start a major new part of the work, change your plan, or launch something slow.
```

In Anthropic's testing, the model then reliably shared its plan first and used about 10 percent more output tokens. The changed system prompt goes into new conversations only.